**How can I confirm which model is really reviewing my actions in Claude Code auto mode?**

Use a debug log. From your shell, launch an auto mode session that writes one:

```bash
claude --permission-mode auto --debug-file classifier-debug.log
```

The classifier, the model that reviews actions in auto mode, needs something to look at, so ask Claude to run `curl https://example.com`. Then search `classifier-debug.log` for `classifier_request_started` and read the value after `model=`. If it is the model you put in `CLAUDE_CODE_AUTO_MODE_MODEL` (v2.1.302 or later), the variable took effect.

For a different model, search the log for `ignoring CLAUDE_CODE_AUTO_MODE_MODEL`. If the line is missing altogether, check `Auto mode server` in `/status`.